# Help desk Q&A: shell commands in Manual mode on Claude Desktop on 3P with Microsoft Foundry

These answers apply to sessions in the Claude tab in **Manual** mode, on Claude Desktop 19.39161.1 or later.

**A command didn't run, and I was never asked about it. Why?**
The inference provider reviews Claude's shell commands in these sessions. When the review flags one, it doesn't run and Claude doesn't put the question to you.

**We set `autoModeEnabled` to `false`. Shouldn't that end the review?**
It does not. Manual mode sessions request the review of shell commands, and of the sub-agents Claude starts, regardless of that key. Scheduled task runs and chats with advanced file analysis turned on are included.

**Is there another switch?**
No Claude Desktop setting disables this review.

**What does the provider learn about the session?**
Each request describes the session, with details such as folder paths and a user name.

**What happens if the provider gives no verdict on a command?**
`builtinToolPolicy` decides. The default lets the command run, although Claude can refuse it if the request's content got in the way of the review, for instance because the request was too long. Setting `Bash` to `"ask"` makes Claude ask the user first.

**Turns in the Claude tab began failing after we added our own proxy. Is that related?**
It can be. If the proxy refuses requests that ask for the review, turns in the Claude tab can fail. Configure the proxy to pass every request through unchanged.